Eleven tools support searching tables and metrics, exploring field values, and constructing or running queries against Metabase data from Claude. One is simply `search`. Two name tables (`get_table` and `get_table_field_values`), and two name metrics (`get_metric` and `get_metric_field_values`). Four have "query" in the name: `construct_query`, `execute_query`, `query` and `visualize_query`. The last two are `create_question` and `create_dashboard`. This set of tools belongs to the Metabase listing in the Claude Marketplace, found at claude.com/marketplace/plugins/metabase.